A sailing school pastes its whole instructor handbook, about 140,000 characters, into the standing instructions of its Claude assistant. The handbook mixes a few pages on how to speak to students with long chapters on knots, docking and reading tide tables.

An agent in Claude Managed Agents has two optional fields, both passed to `agents.create()`, that divide this material. `system` is the system prompt. It defines the agent's behavior and holds up to 100K characters, which the full handbook exceeds. `skills` is an array of customized best-practices context with progressive disclosure, and an agent can have at most 500 of them.

The school keeps the role, tone and general conduct of the assistant in `system`. The chapters of technique become skills, for instance one for knots, one for docking and one for tides.